Anthropic's AI-native SDLC playbook, written by Louis Claxton and dated August 21, 2026, tells an engineer how to divide work before running parallel Claude Code sessions. A parallel session is another full Claude Code instance working a separate task. The playbook advises splitting the work into tasks that touch different files, and it points to the plan produced in the plan mode play (Stage 3: Build) as the place to see which pieces are independent. Tasks that share files are not parallelized: they run in a single session, one after another.